**Q: Three of us will share the Claude Gateway deployment on Cloud Run. I assumed we'd just check the Terraform state into git so everyone has it. Any problem?**

Don't do that. The Claude Gateway Terraform example in the anthropics/claude-code repository (`examples/gateway/gcp/terraform/`) warns that Terraform state holds secrets and must never be committed. For shared use it lists a remote backend as a prerequisite, which keeps state shared, locked and out of git. The example shows a GCS backend for this, with your own bucket name filled in:

```hcl
# backend.tf
terraform {
  backend "gcs" {
    bucket = "<your-tf-state-bucket>"
    prefix = "claude-gateway/cloudrun"
  }
}
```